The more that depends on a review's outcome, the more closely a person should read the results first. That rule of proportion applies to document reviews run by Claude Tag in Slack: findings are to be read before anyone acts on them. Suppose one verdict looks doubtful. There is a direct way to check it, which is to stay in the thread where the findings were posted and ask Claude to show its work.